A `tool_use` block paired with `stop_reason === "end_turn"` can appear after a fallback on the Claude API, when the message still holds the call made by the model that refused. A streaming loop over the beta tool runner in the TypeScript SDK (`@anthropic-ai/sdk`) should break on that pairing and leave the tool unexecuted. Place the test ahead of any check that throws for truncated tool input.

```typescript
const message = await messageStream.finalMessage();
const hasToolUse = message.content.some((b) => b.type === "tool_use");
if (hasToolUse && message.stop_reason === "end_turn") break;
```